**I'm new to the Zoom Contact Center SDK on iOS and not sure what has to happen first. Do I log in, open the chat UI, or set up listeners?**

Of those three, listeners come first. The Contact Center iOS runbook in the partner-built Zoom plugin, in Anthropic's anthropics/knowledge-work-plugins repository, gives this lifecycle order:

1. Initialize the SDK context early.
2. Get the channel service and register listeners or delegates before taking any actions.
3. Authenticate or log in, where that is required.
4. Start or fetch the channel UI, and handle engagement status transitions.

So opening the UI is the final step, and login applies only where it is required. The runbook's decision tree names a listener registered too late as one cause of missing events.